To swap in its own implementation, the developer of a travel-blog writing assistant defines a custom tool mid-conversation and gives it the name of an Anthropic-defined server tool already in the chat. The aim is to keep existing prompts working. The request fails with a 400 error, and `error.details.error_code` reads `tool_name_conflict`.

The Messages API beta for defining tools in a message (header `inline-tools-2026-09-15`) lets a `tool_definition` replace an earlier definition under the same name, but it can't reuse the name of a different type of tool. The custom tool needs a name of its own. If the server tool should stop being offered, a `tool_removal` block with a reference withdraws it.

Upgrades are treated differently. Sending a newer version of the same tool under its current name is allowed, because a newer version doesn't count as a different type.